The Compliance API, while switched off on Claude Platform, treats two kinds of events differently. Access Transparency events, which record someone at Anthropic viewing your data, continue to be recorded by Anthropic. You can't read them during that time, but they are readable once the Compliance API is on again. The rest of your organization's activity isn't recorded while the API is off, and it can't be recovered later.